**I asked Claude Code for a pie chart and got bars. Did it misunderstand me?**

Probably not; that is what the bundled dataviz skill was updated to do in Claude Code 2.1.314 (October 30, 2026). For donut and pie chart requests, the skill answers with ranked bars or with a segmented bar that prints its values.

The same release updated the skill's advice on axis labels. It advises printing y-axis tick labels in full when they are under 10,000, and printing horizontal tick labels in full when they are under a million, where they fit.